Displaying files that an MCP tool returned does not require parsing the result text in the Claude Agent SDK for TypeScript, as of release 0.3.257. That release started collecting the tool's `resource_link` blocks in a field of their own on the user message that delivers the MCP tool result. A host finds them under `tool_use_result`, in the property `resourceLinks`, written in full as `tool_use_result.resourceLinks`.